**Setup finished on Docker Compose. How do I know the MCP tunnel proxy picked up the new certificate?**

The proxy's log tells you. While replacing the certificate authority (CA) of a Claude Enterprise MCP tunnel, whether setup created it or you supplied the CA and key, repeat this from the deployment directory after the certificate check prints `OK`:

```bash
docker compose logs --since 1h mcp-proxy
```

You are looking for `TLS certificate reloaded`, and its time must be later than the setup run. An earlier line doesn't count. Give it 2 minutes. If the line still hasn't appeared, create the proxy and tunnel client containers again instead of waiting longer. A deployment with added hosts needs one more action, which is copying the new certificate to each of them.